**Claude Code: Open in Side Bar and Claude Code: Open in New Tab**

**Claude Code: Open in Side Bar** and **Claude Code: Open in New Tab** are Command Palette commands in the Claude Code VS Code extension that choose where the chat panel opens. The first keeps the panel visible while you work. The second opens a new conversation as a tab beside your files. After you run either command, Claude Code opens in that place by default.